`fallbacks` is the Claude API setting for server-side fallback, and with structured outputs its reach depends on how it is filled in. Take a request that has a JSON schema and targets Claude Mythos Preview or a model numbered 5.5 or lower. Through fallback, that request can arrive at a model later than Claude 5.5 only if one of its `fallbacks` entries names the later model. Setting `fallbacks: "default"` leaves the request among the earlier models.